The Activity Feed's usual indexing lag of 1 minute does not apply to `anthropic_access` and `cmek_preserve`, the two event types that Access Transparency writes to the Claude Platform Compliance API when Anthropic views or preserves content. Either can become visible up to 2 business days after its `created_at` value. If you poll by `created_at` window, using the `created_at.gte` and `created_at.lt` filters, make consecutive windows overlap by at least 2 business days so that a late-indexed event is not dropped.